Designing a new MCP (Model Context Protocol) transport is easier when the server never opens a sampling or elicitation exchange on its own. A future transport can assume that these requests always sit inside a client-initiated request, so it can leave out support for arbitrary server-initiated request/response flows on standalone channels, and it has simpler request correlation and lifecycle management. The assurance behind this comes from SEP-2260, created on 2026-02-16.